The code execution tool on the Anthropic API lets Claude carry out an analysis within a single interaction. According to Anthropic's May 22, 2025 announcement, which paired the beta tool with Claude Opus 4 and Sonnet 4, Claude can load datasets, generate exploratory charts, identify patterns and iteratively refine its outputs based on execution results. Complex analytical tasks are handled end-to-end, rather than Claude just suggesting code for the developer to run separately.